To find out whether the tokens for the Zoom plugin's bundled MCP connectors are available in the shell, a developer can echo each variable and look for blank output. A blank line signals a token that needs exporting, and `concepts/oauth-setup.md` in the zoom-mcp skill explains how.

```bash
echo "${ZOOM_MCP_ACCESS_TOKEN:+set}"
echo "${ZOOM_DOCS_MCP_ACCESS_TOKEN:+set}"
```

These two commands make up the first preflight check in the zoom-mcp runbook, part of the partner-built Zoom plugin in Anthropic's knowledge-work-plugins repository.